**Progress-update instruction: exact wording and triggers**

The progress-update instruction is text added to the system prompt of a Claude Opus 5.6 coding agent:

```text
Before you start, tell the user in a sentence or two what you plan to do. While you work, give the user a short update alongside your next tool call whenever you start a major new part of the work, change your plan, or launch something slow.
```

It requests a short plan ahead of any tool call. It then names three moments for an update: a major new part of the work, a changed plan, and the launch of something slow.